Per-agent credentials reached two Anthropic products at different stages of availability in the December 8, 2026 changelog announcement. For Claude Tag, the feature entered public beta. For Claude Managed Agents, it entered private beta, with access granted on request. The feature in both cases is Workload Authorization Grant, abbreviated WAG, an OAuth-based open standard under which each agent receives a short-lived credential of its own.